**How uncertainty is classified**

If the server examining a plugin version cannot exclude a privileged condition, such as a hook or an embedded shell command, it does not give the version the benefit of the doubt. A version in that position, provided it is not `remote`, gets `privileged` in the `reach` field of the Claude Enterprise Plugins API. Only a version that falls outside both of those classes, usually one built purely from skills, commands and agents with no file triggering a condition, receives `contained`.